Who should be able to read the Terraform state for your Claude Platform resources? Only the pipeline that applies it. Restricted reading is one of several properties to look for when you choose storage for a project on the Anthropic Terraform provider. The storage should also encrypt the state, keep versions of it, log access, control access and provide locking. The place that has to satisfy all of this is the project's remote backend.